**Told it's disabled when the Owner says it's on**

A new hire, Aiko, complained that her company had blocked her from continuing a coding session on her phone. The Owner checked the admin settings and found the toggle on. Aiko had launched an older Claude Code release while offline, and it printed `Remote Control is disabled by your organization's policy`.

Remote Control connects a local Claude Code session to claude.ai/code or the Claude mobile app, and Claude Code keeps it off until it can confirm that the organization allows it. Before v2.1.281, failing to fetch that policy with no saved copy on the machine produced the "disabled" message. From v2.1.281 on, the same state appears as "Couldn't verify your organization's policy for remote control".

On an older version, then, "disabled" may only mean that the policy never loaded. Aiko should restore her network connection and run `/remote-control` again.